**When some of the traffic contains health information**

An appointment-scheduling product serves salons, repair shops and a few clinics, all through Claude on Amazon Bedrock. Messages from the clinics include patient health details. The developer hopes to give every client control over the storage of retained conversations, and assumes that an existing agreement with AWS covers the clinics.

The feature in question is Enterprise Frontier Safeguards (EFS), and the assumption is wrong. EFS must not be used for traffic that includes protected health information (PHI), and a Business Associate Agreement (BAA) with the cloud provider does not change that. The clinics' traffic has to stay out of EFS.

A second check applies to the whole company. If it has a BAA with Anthropic itself, EFS is not currently available for its organization on Amazon Bedrock.